**Q: I'm new to this and learn best from examples. Could you walk me through one question going through a RAG app that uses the Claude API?**

Start with a long financial report that your application has already split into chunks, which are smaller pieces of its text. Splitting a document and sending only the relevant pieces is Retrieval Augmented Generation, or RAG.

A user types, "What risks does this company face?" Your application searches through its chunks and finds the "Risk Factors" section. It then builds a prompt that contains the user's question and just that chunk, leaving out others such as Balance Sheet and Auditor's Report. Claude receives this much smaller prompt and can focus on the relevant content. The retrieved chunk isn't guaranteed to contain all the context Claude needs.